**`redirectPort` in `inferenceVertexWorkforceOidc`**

`redirectPort` is an integer attribute of `inferenceVertexWorkforceOidc`, the object that describes your identity provider for Workforce Identity sign-in in Claude Desktop on 3P with Google Cloud's Agent Platform (formerly Vertex AI). It fixes the loopback port for the sign-in redirect. When it is unset, the app picks a free port each time. Entra ID accepts any loopback port, so leave the attribute unset there. Set it for a provider that requires an exact port match, such as Okta, and register `http://127.0.0.1:<port>/callback` with that provider.